**Handling a system that has not been connected yet in commerce-agents**

Keeping the prompt bytes unchanged is the reason an anthropics/commerce-agents deployment leaves a tool registered even when the system behind it is not yet wired. The corresponding backend method fails instead, and for merchant methods the failure is raised as `ChangeNotApplicable` (`merchant_agent/changes.py`). A smaller case arises when a working system does not serve a single item or a single seller. The signal for that case is `NotOffered`, defined in `shopping_agent/backend.py`.